A network engineer at an engineering firm sees Claude Code traffic arriving at an internal relay server even though the sessions address a public API host. He wants to know when that relay was set up and by whom.

The server is likely an agent proxy destination: a server to which a rule can send a Claude Code session's allowed outbound requests in place of the host each request names. Creating one is recorded in the Compliance API feed as `ccr_agent_proxy_destination_created` (the `CcrAgentProxyDestinationCreated` object):

```
GET /v1/compliance/activities?activity_types[]=ccr_agent_proxy_destination_created
```

Each event names the `actor`, the `destination_id` (for example "apd_01HX...") and the `profile_id` of the agent proxy profile it belongs to, with an optional `created_at` time. He keeps paging until `has_more` is `false` so no creation is missed.